Keeping strangers' messages away from Claude means stopping them inside the Claude Code channel server, ahead of the `mcp.notification()` call that emits an event. The message handler looks up the sender's ID in a set of approved senders and simply returns when it is missing, so the message disappears without notice. That set is the allowlist, built in TypeScript from `access.json` or something equivalent:

```ts
const allowed = new Set(loadAllowlist())
// in the message handler, before emitting
if (!allowed.has(message.from.id)) { return }
```

The lookup uses the sender, not the room. On Team and Enterprise plans, the organization must enable channels, which are a research preview.